**List Workspace Members and Create Workspace Member (Claude API, beta)**

List Workspace Members and Create Workspace Member are two of the Claude API's beta organization endpoints, and they share one path that ends in `members`. The HTTP method tells them apart. List Workspace Members uses `GET` to list the members of the workspace given by `{workspace_id}`, while Create Workspace Member uses `POST` to create one.

```
GET  /v1/organizations/workspaces/{workspace_id}/members
POST /v1/organizations/workspaces/{workspace_id}/members
```